**System prompt instead of turn-scoped reminders**

The system prompt can carry a request that Claude give regular updates during long agent turns. This is the option for environments that lack turn-scoped system messages, the beta Claude API feature in which a system entry with `"clear_at": "next_user_message"` instructs Claude until the next user message. Where that feature exists, an application can wait for several silent steps and then send a reminder. Where it doesn't, the request for updates is written into the system prompt.